**`client.messages.count_tokens()` in the Anthropic Python SDK**

`client.messages.count_tokens()` counts the input tokens of a Claude API request before that request is sent. Pass it the model ID, the `messages` list and the `system` prompt that you plan to use. The response has an `input_tokens` field holding the count, which is useful for estimating cost.

```python
count_response = client.messages.count_tokens(
    model="claude-opus-5-6",
    messages=messages,
    system=system
)
print(count_response.input_tokens)
```